**Handling a link from an MCP server safely**

A familiar AWS host proves little: all AWS accounts share it, so it reveals neither who made a link nor where it leads. In beta Managed Agents on Amazon Bedrock, the service validates only form and host, never the page. Regard the link and its message as untrusted MCP server content. Show the full address and the asking server's name (`mcp_server_name`), leave it unfetched until the person decides, then open it in a browser view unreadable to your application and to any model. These rules cover `agent.mcp_elicitation` requests of `type: "url"`.